**The Keys check**

The Keys check in Enterprise Managed Auth (Claude connectors, Team and Enterprise plans) obtains the keys for verifying an identity assertion, the signed JWT Claude presents. The authorization server fetches `<iss>/.well-known/openid-configuration`, confirms the document's `issuer` equals `iss`, then fetches the key set at `jwks_uri`. A Claude issuer's document isn't a full OpenID Connect configuration, so the developer reads those two fields directly. The server ignores any key or key URL in the assertion's header and doesn't pin a key. It caches keys as response headers permit and fetches again when it meets an unknown `kid`.